`on_join_clicked` is the handler in the partner-built Zoom plugin's Linux GTK example that initializes the Zoom Video SDK and joins a session. It first fills a `ZoomVideoSDKInitParams` with the domain `https://zoom.us` and calls `initialize`. Next it sets `sessionName` and `token` on a `ZoomVideoSDKSessionContext` and passes that context to `joinSession`.

```cpp
ZoomVideoSDKInitParams params;
params.domain = "https://zoom.us";
m_sdk->initialize(params);

ZoomVideoSDKSessionContext context;
context.sessionName = m_sessionEntry->get_text().c_str();
context.token = m_tokenEntry->get_text().c_str();
m_sdk->joinSession(context);
```